An `Idempotency-Key` has no place in a Claude Plugins API request, because no endpoint accepts one. This affects both upload endpoints, Create a plugin and Create a version. An upload that is sent again without a check can store the same files a second time, and a single version cannot be deleted afterward. When an upload fails, read the response first and use it to decide whether the files were stored. Resend only after that question is settled.